**The Wallets query in tres-rollup-rules**

The tres-rollup-rules skill in the TRES Finance plugin for Claude Code lists wallets with this GraphQL query:

```graphql
query Wallets { internalAccount { totalCount results { id name identifier parentPlatform platforms balancesCount status } } }
```

From the results Claude collects each wallet's integer `id`, which serves as the rollup rule's `internalAccountId`. Platform information on a TRES Finance wallet comes from two fields, `platforms` (a list) and `parentPlatform` (a string). Wallets have no singular `platform` field.